The TaxAct plugin for Claude, listed in the Claude marketplace, provides eight tools. Its listing names them in this order:

- `compare_filing_costs`
- `estimate_taxes`
- `connect_with_expert`
- `tax_document_checklist`
- `ask_tax_question`
- `find_interview_topic`
- `tax_deadlines`
- `explain_tax_document`

TaxAct's listing summarizes the plugin's purpose as comparing filing costs, estimating a refund, and checking what documents are needed.